**Newbie here, sorry! We have a workspace with Anthropic Human Review switched off. How do I know if a customer's traffic is allowed to use it under Enterprise Frontier Safeguards?**

The feature that covers this is `human_review_exemption`. When you offer Enterprise Frontier Safeguards (EFS) to customers on Claude Platform, each customer's user profile has a `programs.efs` field, and its `features` object says what Anthropic's approval covers. The `human_review_exemption` entry lets that customer's traffic use a workspace where Anthropic Human Review is turned off.

Call `GET /v1/user_profiles/{id}` for the customer and find:

```json
"human_review_exemption": { "status": "active" }
```

The `status` has two possible values, `active` and `inactive`. It can become `inactive` even while the overall `programs.efs.status` stays `active`, so read the feature directly.